A construction progress tracker sends site photos from supervisors' phones to Claude using the Messages API on Amazon Bedrock. The developer added a check on the size of each file on disk, and she plans to pack a whole day's photos into one request.

Both choices need another look. On Amazon Bedrock, the Messages API caps every image at 5 MB, and the measurement applies to the base64-encoded form, which is the text encoding Bedrock requires for images. Bedrock also has a lower total request size, so many individually acceptable photos can still be too much together.

She should measure each photo after encoding, then resize, crop or compress any that exceed 5 MB and split large sets across requests. Lossy JPEG or WebP compression shrinks requests but can introduce artifacts, so she should inspect the actual images being sent.